**`anthropic-beta` requests reuse the route's action**

`anthropic-beta` is the request header used for beta variants of a route. On Claude Platform on AWS, every IAM action authorizes its routes with that header present as well as without it. `CreateFile`, for example, covers `POST /v1/files` in both forms, and `ListModels` does the same for `GET /v1/models`. No separate IAM action is required for a beta variant.